Stopping a prompt before inference requires a check that runs in real time. Having each governed prompt sent to your organization's AI security server, which can deny it, is the role of inference hooks. Looking back at what happened, with richer data like full non-text files and organization settings, is handled by Anthropic's Compliance API.